Confining a Claude Managed Agents agent's web access to certain sites, or keeping it away from others, is done tool by tool. The `web_search` tool and the `web_fetch` tool each take a `configs` entry holding a list of plain hostnames, where listing a host includes its subdomains. An entry such as

```json
{"type": "web_fetch", "name": "web_fetch", "allowed_domains": ["example.com"]}
```

admits `example.com` and the names beneath it. The list is named either `allowed_domains` or `blocked_domains`, and a given entry carries one of those two fields.